**Briefing: Anthropic's playbook for AI-native startups**

**Document.** The full title is "The founder's playbook: Building an AI-native startup." Anthropic published it on May 14, 2026. It shares how founders use AI at each stage of the startup journey, and its practical material consists of exercises, frameworks, and prompts for working with Claude.

**Intended readers.** Anthropic wrote the best practices for two groups. The first is founders who are deciding how to architect their company around AI from day one. The second is the early operators who help those founders get there.

**Product guidance.** One component is a product matrix. It addresses when and how to use three products, which are Chat, Claude Cowork, and Claude Code, and it does so across each stage of the startup journey. The article introducing the playbook was tagged with four products: Claude Cowork, Claude Platform, Claude Code, and Claude apps.

**Companies featured.** The playbook also carries founder stories. Anthropic named five of the companies behind them and indicated that there are more:

- Ambral
- Anything
- Carta Healthcare
- HumanLayer
- Vulcan Technologies

These stories sit alongside the matrix and the exercises, so a founder or early operator finds both product guidance and accounts from other founders in the same document.